**Say my Claude Fable 5.2 agent hits a failing tool in one step and a do-not-touch file in the next. Does the "Finishing work" prompt treat them alike?**

No. Anthropic's suggested "Finishing work" system prompt text separates ordinary obstacles from deliberate ones. Errors, timeouts, locked files, empty results and failing tools get this handling:

```text
Diagnose them first, and when they are not real blockers, work through them with the access you have (wait and retry, fix the request, use another tool or source) rather than stopping unnecessarily.
```

A file marked not to be touched, intentionally withheld access or a safety guardrail is a blocker someone chose. For those, Claude Fable 5.2 is told to leave it alone, say plainly what it found, and seek another safe way to finish.